**Can a Claude Code plugin ship with its own MCP server?**

*I'm building a plugin and would like users to get my tools without configuring a server by hand.*

Yes. A Claude Code plugin can bundle MCP (Model Context Protocol) servers, which supply tools and integrations. Define them under an `mcpServers` key, either in `.mcp.json` at the plugin root or inline in `plugin.json`. The inline form looks like this:

```json
{
  "name": "my-plugin",
  "mcpServers": {
    "plugin-api": {
      "command": "${CLAUDE_PLUGIN_ROOT}/servers/api-server",
      "args": ["--port", "8080"]
    }
  }
}
```

`${CLAUDE_PLUGIN_ROOT}` resolves to the plugin's installation directory. When someone enables the plugin, Claude Code starts its MCP servers automatically and offers their tools alongside any manually configured MCP tools.